During code review on a birdwatching app, a teammate leaves a comment: the request sends Claude both a sighting note and a definition of the fields to return, so does any of it stay behind afterwards?

The app uses structured outputs, the Claude Platform feature that makes Claude's response follow a JSON schema sent with the request. Its eligibility for zero data retention (ZDR) is qualified, and the qualification concerns the schema:

- Prompts are not stored, so the sighting note is not kept.
- Claude's outputs are not stored, so the extracted species and location are not kept.
- The JSON schema alone is cached, for up to 24 hours since last use.
- Restrictions apply to Covered Models.

The developer's reply is therefore that only the field definition stays, and the 24 hours are counted from the most recent use of that schema, not from the first.